**Where to get the images and chart for self-hosted sandboxes**

An infrastructure administrator at a game studio is preparing to run Claude Managed Agents self-hosted sandboxes on Kubernetes. He has cloned the `anthropics/anthropic-cli` repository and assumed he would need to build each container image himself and push it to the studio's own registry before deploying anything.

Published copies are the place to look first. Version 0.1.0 of the repository's sandboxes component, dated 2026-11-06, published four artifacts to Google Artifact Registry, Google's service for storing container images and packages:

- the dispatcher image
- the sandbox image
- the sandbox source image
- the Helm chart, which is the package that Helm installs on a Kubernetes cluster

Because that release placed the three images and the chart in Google Artifact Registry, he can take the published artifacts from there rather than starting with a build of his own.